**Q: Two things I've been working around: I hardcode the built-in tool names to check my permission rules, and I'd like to load an extra plugin folder without starting a new session. Any proper support?**

Version 0.3.301 of the TypeScript Claude Agent SDK covered both.

For tool names, it added two exports. `BUILTIN_TOOL_NAMES` holds the public built-in tool names, and `LEGACY_TOOL_NAME_ALIASES` holds their earlier names. They are meant for checking permission rules and tool settings, so they can replace your hardcoded list.

For plugins, the same release added `addPlugins` to `Query.reloadPlugins()`. With it, a host (your application) can load more plugin folders into a session that is already running.